**Q: What options does the `/demand-draft` command take? Can I get past the checklist?**

The `/demand-draft` command in the litigation-legal plugin of Anthropic's claude-for-legal repository has two flags:

```
/demand-draft [slug] [--skip-gate] [--version=N]
```

`--skip-gate` bypasses the pre-draft checklist, the gate covering privilege, admission risk and other issues that otherwise runs before drafting. Its use is logged, and the skill says to use it only when the checklist was run separately and documented. `--version=N` drafts the letter as `draft-vN.docx`. Without that flag, the default is the next version number.